Priya's fork of the email agent demo in the anthropics/claude-agent-sdk-demos repository reads receipts from her inbox. The same function parses each receipt and also builds the markup that shows the totals, so every layout tweak risks breaking the parsing.

The demo's UI State and Components Specification proposes an architecture that removes this coupling by keeping state management independent of presentation. Actions and listeners manipulate the data, which is called UI state: persistent, structured data stored in the database. Components, which are React components in the chat interface, render it. Priya's listener would only write data through its TypeScript context:

```typescript
async function saveExpenses(context: ListenerContext, data: unknown) {
  await context.uiState.set("financial_dashboard", data);
}
```

A separate component receives that data in its `state` prop and decides how it looks. She can then redesign the chart without opening the receipt parser.